Knowing roughly which way a change moves the wait is about all that a small amount of money can establish when timing a Claude API application. Each timed comparison calls the API and is billed, so the cost has to be estimated and planned for, unlike reading code or logs. A team with little to spend should expect a direction and an approximate size from its results. The money set aside for these timed runs is the measurement budget of `/claude-api latency-optimize`.